**List Plugin Versions** is an endpoint of the Claude Plugins API that returns the versions of one Plugin, ordered newest first. Its method and path are:

```
GET /v1/organizations/plugins/{plugin_id}/versions
```

The path parameter `plugin_id` is a string holding the Plugin's ID, which carries the prefix `plugin_`, as in `plugin_01JyHfbRkZvD1gW7oTqXc3Ne`. Only Claude Enterprise organizations can use the Plugins API. Claude Platform (Claude Console) organizations and organizations with HIPAA readiness enabled do not have it.